A three-month pilot of a Claude-powered quiz writer is starting at a driving school, and it might be extended. The developer assumes that he can create a short-lived credential now and lengthen its life later.

That plan fails on one setting. The credential is a Developer API key, the secret that lets code call the Claude API, and the Claude Console's **Create key** dialog asks for a name plus three settings:

* **Expires:** how long the key lasts. It can't be changed after the key is created.
* **Linked account:** who the key acts as.
* **Scope:** the workspace that the key works in.

Since **Expires** is fixed at creation, the developer should weigh the possible extension before choosing a value. He also settles whose identity the quiz writer uses and which workspace it belongs in, then names the key and fills in all three settings.